**`webhook-id` as a deduplication key**

The `webhook-id` header on an organization webhook delivery holds the same value as the event's `id`. Organization webhooks are a Claude API beta feature through which Anthropic sends events about your organization to a registered URL. One event can reach an endpoint more than once, and each copy keeps the same `id`. Receivers should therefore deduplicate on that value, treating a delivery whose `id` they have already handled as a repeat.